Three developers at a trout hatchery's software vendor share a Claude assistant that interprets water-quality readings. Its ID lives in a chat message, and nobody can say which instructions are current. They want the definition in their repository with the rest of the code.

Managed Agents (beta) on Claude Platform supports this through the `ant` CLI. The agent, a saved configuration of model, system prompt, tools, MCP servers and skills, is defined as a version-controlled file and synced:

```
ant apply
```

The command records the agent's ID in `claude-lock.json`. Each run loads that ID and calls `sessions.create()`.

One rule follows. All later changes go through the file: edit it, then re-run `ant apply`. If someone updates the agent outside the files, for example with a direct `POST /v1/agents/{id}`, the next `ant apply` refuses to run.